**Decision guide: where does the workspace ID go?**

On Claude Models on Google Cloud (Anthropic managed), the Claude API that Anthropic operates behind a Google Cloud project, the right place for the workspace ID depends on how you make the call.

**You use an SDK client (beta) and configure it by environment.** Set `ANTHROPIC_GOOGLE_CLOUD_WORKSPACE_ID`. The only setting that lifts this requirement is a base URL in `ANTHROPIC_GOOGLE_CLOUD_BASE_URL`. A client with no workspace ID and no base URL raises an error.

**You want code to decide.** A value set at construction overrides the variable. In Java, call `.workspaceId()` on `GoogleCloudBackend.builder().fromEnv()`. In C#, fill `WorkspaceId` on `GoogleCloudClientOptions`. In Rust, call `.workspace_id()` on `google_cloud::ClientBuilder::from_env()`. The project is set alongside it, with `.project()` in Java and Rust and `Project` in C#.

**You send raw HTTP.** The ID lives in the URL. Do not add an `anthropic-workspace-id` header, and do not add `x-api-key` either. The request authenticates with `Authorization: Bearer <Google access token>`.

**You call organization or user profile routes.** Paths that begin with `/v1/organizations/` don't need a workspace ID, and neither do the `/v1/user_profiles` routes.

**You use the `ant` CLI.** Pass `--google-cloud-workspace-id` or set `ANTHROPIC_GOOGLE_CLOUD_WORKSPACE_ID`. The similar-looking `--workspace-id` flag and `ANTHROPIC_WORKSPACE_ID` variable are wrong here: each causes a header to be sent that the platform refuses, so omit the flag and unset the variable.